Network requirements for an MCP tunnel install in Claude Enterprise span three subjects: hostnames, ports, and forward proxy settings. Apart from these, the organization's IP allowlist applies to connect tokens, so an install that uses a connect token needs an allowlist entry. That allowlist doesn't limit where a research preview tunnel's token works, which makes it something to check when upgrading from the research preview.